**Coming from Python, where I catch `ProcessError`. Which error class do I import in the TypeScript Agent SDK for when Claude Code exits nonzero?**

There isn't one. The TypeScript Claude Agent SDK reports a nonzero exit of the Claude Code CLI as a plain `Error`, which rejects the `for await` loop over the messages from `query()`. The message looks like this:

```
Claude Code process exited with code 1. stderr: <tail of the CLI's stderr>
```

Put the loop inside `try`/`catch` and match on the message text:

```typescript
try {
  // for await loop over query()'s messages
} catch (err) {
  if (err instanceof Error && err.message.includes("Claude Code process exited with code")) {
    // handle the nonzero exit
  }
}
```